**I assumed a Claude Managed Agents dream was a black box until it finishes. Is there really no way to see what it's doing?**

You can watch it live. A dream, the research-preview job that curates an agent's memory store from past transcripts, runs its pipeline inside an underlying session. Once the dream's status is `running`, its `session_id` field identifies that session. Stream the session's events and you see, in real time, what the dream reads and what it writes.

Missing the live run doesn't cost you the record. When the dream reaches a terminal state (`completed`, `failed` or `canceled`), the session is archived rather than deleted, so its transcript is still available. The field is `sessionId` in Java, `sessionID` in PHP and `SessionID` in C# and Go.